# Exercise: an invoice that Claude can't fit to its schema twice in a row

**Problem.** A Python job uses Claude structured outputs on `claude-opus-5-6` to pull an invoice number from a message. Write code that tries twice and never loses a record, then explain what to investigate if both attempts stop with `schema_enforcement_failed`, the stop reason that models later than Claude 5.5 can use when output doesn't match the schema.

**Solution.**

```python
import json
import anthropic

client = anthropic.Anthropic()

def extract(text):
    for attempt in range(2):
        response = client.messages.create(
            model="claude-opus-5-6",
            max_tokens=1024,
            messages=[{"role": "user", "content": f"Extract the invoice number: {text}"}],
            output_config={
                "format": {
                    "type": "json_schema",
                    "schema": {
                        "type": "object",
                        "properties": {"invoice_number": {"type": "string"}},
                        "required": ["invoice_number"],
                        "additionalProperties": False,
                    },
                }
            },
        )
        if response.stop_reason == "end_turn":
            texts = [block.text for block in response.content if block.type == "text"]
            return json.loads(texts[-1])
        if response.stop_reason != "schema_enforcement_failed":
            break
    print(f"Needs review ({response.stop_reason}): {text}")
    return None
```

**Why it works.** `json.loads` runs only at `end_turn`, and any other stop reason yields no usable output. That guard matters because a failed response can have empty `content`, truncated JSON or no JSON at all. The failed response is discarded, and `messages` is rebuilt without it. The loop stays short partly because failed responses are billed too.

**After two failures.** First check that the prompt and the schema request the same keys and values. If they agree, further attempts might not help: the message may contain no invoice number even though the schema requires one, or it may describe a case that the schema can't express. The record is therefore logged for a person to review instead of being dropped.